`get_recording_resource` is a tool on the main Zoom MCP server that retrieves recording-oriented assets for a specific meeting under the verified scope `cloud_recording:read:content`. The Zoom plugin's tool reference lists `meetingId`, a meeting UUID or recording-capable identifier, as required. Optional parameters are `types` (resource type selector), `clip_num` (clip or segment selector), `play_time` (playback position), `raw_passcode` (plaintext recording passcode) and `encode_passcode` (encoded recording passcode). Its output includes resource families such as transcript timelines, summaries, next steps and play URLs.